With final exams two weeks away, an engineering student is clearing his iPhone's home screen down to a calendar and a timer. Claude is one of the apps he wants off the phone for now, and he pays for a Claude subscription.

Removing Claude for iOS, the Claude app on iOS devices, is done from the home screen:

1. Hold down on the app until the menu options appear.
2. Select "Remove App".
3. From the next series of options, select "Delete App".

These steps uninstall the app, but they do not automatically cancel an active paid Claude subscription. If he means to keep his subscription, nothing more is needed. If he wants it to end as well, he has to cancel it separately by following the Claude Help Center article "How do I cancel my paid Claude subscription?"